`/rewind` affects what Claude Code restores when you switch renderers, for example with `/tui fullscreen` to enter the fullscreen rendering research preview. The relaunch carries the conversation as it appears on screen, so it begins from the rewound point and not from the longer transcript saved on disk. Rewind past your last three messages, and the relaunched session opens without them. Rewind to before your first message, and it opens with an empty conversation.